# Design note: caching, context and thinking controls for a long-running Ruby chat service

## Purpose

This note records when the Anthropic Ruby SDK gained the controls that our long-conversation service depends on, so that we pin a version that has all of them.

## Caching

Two cache features matter. The 1 hour TTL (time to live) for cache control became generally available in 1.7.0 (2025-08-13). Top-level cache control, also called automatic caching, arrived six months later in 1.23.0 (2026-02-19). A release between those two offers the 1 hour TTL without the top-level option.

## Context

Context management features first shipped in 1.10.0 (2025-09-29), together with Claude Sonnet 4.5. Clearing thinking through context management was a later addition, in 1.13.0 (2025-10-29). Autocompaction came in 1.16.0 (2025-11-24), the release that also added Claude Opus 4.5, Effort, advanced tool use features and Computer Use v5. The `context-1m-2025-08-07` value was added in 1.6.0 (2025-08-12) as a beta.

## Material returned to Claude

Retrieved text can travel as search result content blocks, which releases 1.2.0 (2025-07-18) and 1.5.0 (2025-08-08) both listed. Documents in tool results were supported from 1.9.0 (2025-09-10).

## Thinking display

The thinking display setting reached general availability in 1.24.0 (2026-03-16).

## Decision

The latest of these dependencies is the thinking display setting, so our minimum is 1.24.0. We will not build on `claude-opus-4-1-20250805`: the SDK added it in 1.4.0 (2025-08-05) and marked Claude Opus 4.1 as deprecated in 1.45.0 (2026-06-05).